**Does an AWS Organization's enrollment in Enterprise Frontier Safeguards flow down to the account we use as an EFS platform on Amazon Bedrock?**

It can. An account can inherit Enterprise Frontier Safeguards (EFS) and Enterprise Data Controls if its AWS Organization enrolls. A platform wants EFS only on eligible end customers' projects, so it opts the account out of both programs explicitly:

```bash
aws bedrock put-trusted-access-program-account-enrollment \
  --program-identifier anthropic-efs \
  --opt-in disabled \
  --region us-east-1

aws bedrock put-trusted-access-program-account-enrollment \
  --program-identifier anthropic-edc \
  --opt-in disabled \
  --region us-east-1
```

Here `anthropic-edc` is Enterprise Data Controls. Opting out could end the account's zero data retention too, so don't do this on an account that has zero data retention or that has EFS for your own traffic.